**How a Claude Code mod's model call fails**

A mod's call to `$.model.complete` in Claude Code can go wrong in two different ways. If Claude Code refuses to send the request, as it does for a model that the organization blocks, the call rejects. If the Claude API fails, the call still resolves, but the result has no `text`, and the cause is found in its `reason` field. A mod tells that second case apart from success by testing the result's `isAnswered` field before it touches `text`.

```javascript
const r = await $.model.complete({ model: 'haiku', prompt: e.args })
if (!r.isAnswered) {
  // r.text is absent here; read r.reason
}
```